Priya runs operations for a twelve-person event planning company that recently moved to a Claude Team plan. One morning a coordinator mentions that Claude showed her a map of venues and some pictures of table settings, and Priya wonders who switched that on, since she never touched a setting.

Nobody had to. On Claude Team plans, maps and image search results are enabled by default. They belong to Claude's visual and interactive content. Priya should also know that when these features are active, some data is shared with third-party services: maps are powered by Google Maps and image results by Bing Image Search. The default differs on Enterprise plans, where both features start off and an Owner or Primary Owner has to enable them.